**Must I convert my strings into content block lists before caching works?**

*My Python code passes `system` and every message as plain text. I remember caching needing a big refactor.*

No refactor is required with automatic caching. In the Anthropic Python SDK, add the `cache_control` keyword argument to `messages.create` and leave the strings alone:

```python
import anthropic

response = anthropic.Anthropic().messages.create(
    model="claude-opus-5-6",
    max_tokens=1024,
    cache_control={"type": "ephemeral"},
    system="You are a helpful assistant that remembers our conversation.",
    messages=[
        {"role": "user", "content": "I'm planning a trip to Lisbon."},
        {"role": "assistant", "content": "Great choice. What do you need?"},
        {"role": "user", "content": "Where am I going again?"},
    ],
)
```

The system places the breakpoint on the last cacheable block. Minimum token thresholds for caching still apply, and Amazon Bedrock (`bedrock-runtime`) rejects this top-level field with a 400 error.